A typo can cause Claude's Code Review service to run one review on a GitHub pull request when you meant to subscribe or unsubscribe it. The same happens if a line break pushes the word `always` or `stop` down to a later line. Upper or lower case is fine, and so is extra text afterward, as long as the whole command opens the comment on a single line. Otherwise the misspelled or split command is treated as a plain `@claude review`.